Turning a Jira ticket into a feature that has shipped is the job of one named AI system at etoro. The ticket is the starting point and the shipped feature is the end point. Anthropic's customer case study, which covers the trading and investing company's 2026 work with Claude, calls this system AutoBuilder and distinguishes it from AutoFix, the system that handles bugs in the new mobile app.